**I always understood that Claude's mobile restriction only blocks the apps, and that anyone can just open Claude in their phone's browser. Is that still right?**

No. Both block options of the Mobile app restriction setting (Team and Enterprise plans), Block unmanaged apps and Block all mobile apps, cover Claude in mobile browsers on phones and tablets. If your organization already has a restriction, it also covers mobile browsers starting December 9, 2026, and admins don't need to do anything.

Browser blocking has gaps. Some mobile browsers can't be detected and aren't blocked, and a few parts of Claude, such as Claude Design, still open in a mobile browser. People can keep using Claude in a computer's browser.